`disableBundledSkills` is the Claude Code setting that turns off bundled skills when set to `true`. Bundled skills are the prompt-based skills included with Claude Code, such as `/code-review`, `/debug`, and `/loop`. To hide a single one, set that skill to `"off"` in `skillOverrides`. The `/doctor` setup checkup stays typable when `disableBundledSkills` is on; a `skillOverrides` entry of `"doctor": "off"` or the `DISABLE_DOCTOR_COMMAND` environment variable hides it.